**Labeling discovered models in the picker**

Sometimes Claude Desktop on third-party (3P) can't work out a picker label from the ID of a model that it discovered on an LLM gateway. The gateway can provide the label itself, and it can also supply one line of explanatory text to show under the label. Both values travel on the model object in the gateway's `/v1/models` response, so they matter only when the app makes that call. The label goes in the optional `display_name` field, and the line beneath it goes in `description`.